**We report across several entities. My understanding is that the consolidating reports skill in Carta Investors always generates the full set of statements at once. Correct?**

That understanding is mistaken. The carta-consolidating-financial-reports skill in the Carta Investors plugin, listed on the Claude marketplace, can build either one report or all three. The three multi-entity reports it offers are a consolidating P&L (income statement), a consolidating balance sheet and a consolidating trial balance. It builds them in Excel. If you need only the consolidating balance sheet for your entities, the skill can produce that report alone, and it can produce the P&L, balance sheet and trial balance together when you want the whole set.